**I assumed the leave-tracker skill in Anthropic's employment-legal plugin gives me a dashboard with the full status of every leave. Is that what I'll get?**

No. The `leave-tracker` skill in the Employment Counsel plugin (`employment-legal`, in anthropics/claude-for-legal) describes itself as "not a status board." Its job is to tell the attorney what needs to be done and why. Alerts are raised only for leaves that require action. Leaves with nothing to act on, which the skill calls clean leaves, still appear, but each one is summarized in a single line. If ten leaves are open and two need a decision, expect two alerts with reasons and eight one-line summaries.